A Claude API call that still works from a sandbox may nevertheless need to be relocated. Two questions settle it. Does the call use a key that another organization owns? Is it one of the calls that fail with a key from any organization? A yes to either puts it among the calls to move out of a Claude Managed Agents (beta) `limited` cloud sandbox, whatever its present success rate.